Retrieve, list and stream share one classification in Claude Managed Agents (beta): all three are examples of read endpoints. The applicable limit is 1,200 requests per minute for each organization. The lower figure of 300 requests per minute belongs to create endpoints, such as those that make agents, sessions and environments, and is not the limit for these three operations. An organization's spend limits and usage-tier rate limits remain in effect alongside the read limit.